An `image` content block with a file source sends a previously uploaded picture to Claude through the Messages API. In the Python SDK (0.124.0 or later, no beta header), you first upload the picture with `client.files.upload`, then place the returned ID in the block next to a text block. The Files API behind this is not available on Amazon Bedrock or Google Vertex AI.

```python
import anthropic

client = anthropic.Anthropic()

image_file = client.files.upload(
    file=("photo.png", open("photo.png", "rb"), "image/png"),
)

response = client.messages.create(
    model="claude-opus-5-6",
    max_tokens=16000,
    messages=[{
        "role": "user",
        "content": [
            {"type": "text", "text": "What's in this image?"},
            {"type": "image", "source": {"type": "file", "file_id": image_file.id}},
        ],
    }],
)
```